A prompt that already gets working SQL from Claude can still be made more effective by showing what good answers look like. Placing sample questions next to their SQL, such as "Who is the oldest employee?" with `SELECT name, age FROM employees ORDER BY age DESC LIMIT 1;`, gives the model concrete input-output pairs that help it understand the task better. The Claude Cookbook's Text to SQL guide of September 23, 2024, which runs its prompts on `claude-sonnet-5-5`, calls this technique few-shot learning.